**Q: My Agent SDK agent calls an external API, so I assume it has to hold the API key. I run it for many customers on shared infrastructure and that makes me nervous. Is there any alternative?**

The agent doesn't need to hold the key. Run a proxy outside the agent's environment, send the agent's API requests through it, and have the proxy add the key to each request. Your agent still makes its calls, yet the credential itself is never visible to it. The same arrangement works for Claude Code. Proxy-based key injection is useful in multi-tenant deployments like yours, and also whenever the agent processes untrusted content.